**Q: I have strong opinions about how a financial model should be laid out. Am I right that I can tell Claude once and have it follow my approach next time?**

You are. Claude for Google Workspace, the beta add-on for Google Docs, Sheets and Slides, lets you set preferences. Tell Claude how you build a model, and it works that way the next time. Writing habits can be set the same way: explain how you draft a memo, and Claude follows that approach on the next occasion. Your layout rules for models are the kind of preference this feature is meant to carry forward.